Before his first push to a shared repository, Dele, a student building a Zoom chat helper for his rowing club, wonders which values in his project must not be committed with the code.

The partner-built Zoom plugin in Anthropic's knowledge-work-plugins repository answers this in its Team Chat / Chatbot deployment guide. One of the guide's basic requirements is to keep secrets out of the repo, and it names four:

- `ZOOM_CLIENT_ID`
- `ZOOM_CLIENT_SECRET`
- `ZOOM_BOT_JID`, marked as a chatbot value
- `ZOOM_SECRET_TOKEN`, used for chatbot verification

The client ID is on the list alongside the client secret, so Dele should not treat it as safe to commit. Because his project is a chatbot, the last two apply to him as well. He searches his files for all four values and removes them from anything he is about to commit.